"Why pay to run the same thing twice?" asks the operations lead at a ski resort, whose snow reports are written with the Claude API. The developer has proposed starting a speed project by running today's setup two times over identical tasks, with nothing new under test.

That doubled run is the baseline run of a measured latency search, where many latency changes are weighed on an eval, and it does three jobs. First, the gap between the two runs is the noise, in seconds and in quality, which fills in the numbers of the decision rules. Second, it feeds the prices: the baseline is priced from its measured cost per request. Third, it feeds the eval check, which comes before every search. The developer shows the lead these three uses and schedules the run ahead of any candidate.